**WSL environment (Claude Desktop for Windows, Code tab)**

WSL is a Windows-only environment option in the Code tab of Claude Desktop. An environment is the setting that determines where a Claude Code session executes. Selecting WSL runs Claude inside a WSL 2 distribution on your own machine, where it uses the distribution's Linux toolchain and native paths.